A hand-written retry loop sits in a Python tool that turns bakery orders into daily prep lists. It keeps a list of American region names and builds a new client for the next one whenever a call fails.

A multi-region endpoint on Claude Models on Google Cloud (Google managed) covers what that loop is reaching for. It sends requests to any region in the United States (`"us"`) or the European Union (`"eu"`), with higher availability than a single region gives. In the Python SDK, installed with `pip install -U "anthropic[vertex]"`, the region value selects it:

```python
from anthropic import AnthropicVertex

project_id = "MY_PROJECT_ID"
region = "us"  # Multi-region identifier: "us" or "eu"

client = AnthropicVertex(project_id=project_id, region=region)
```

One client replaces the list of regions. On Claude 4.5 and later models, multi-region endpoints cost 10 percent more than the global endpoint.